**An inherited test bot with an older identifier**

Priya took over a QA bot that uses Claude to click through her company's web shop before each release. In the code she found the string `computer_20251124`, while a colleague's newer project uses `computer_toolset_20260801`. She wondered whether to swap one string for the other and see what breaks.

Both names belong to Claude's computer use tool. `computer_20251124` is the earlier version, and Anthropic publishes migration steps from it to `computer_toolset_20260801`. Following those steps is better than guessing, because the newer toolset's setup covers configs, member tools, batch actions and a `toolset_name` on results.

Priya can find the steps on the computer use page at `https://platform.claude.com/docs/en/agents-and-tools/tool-use/computer-use-tool.md`. The same page has an API support section, which she should read before changing the bot.